The Claude Consumption Unit is a unit that appears in pricing for Claude Platform on AWS, the service that gives AWS customers the Anthropic-operated Claude platform with billing through AWS Marketplace. Pricing for this platform involves Claude Consumption Unit rates. Anthropic's pricing page describes them in its part on Claude Platform on AWS, at https://platform.claude.com/docs/en/about-claude/pricing#claude-platform-on-aws-pricing.